**Running `fakechat@claude-plugins-official`**

`fakechat@claude-plugins-official` is the plugin for fakechat, Claude Code's demo channel (channels are in research preview and require Bun). Install it at the Claude Code prompt:

```text
/plugin install fakechat@claude-plugins-official
```

Then exit Claude Code and start it again with the channel enabled:

```bash
claude --channels plugin:fakechat@claude-plugins-official
```

The fakechat server starts automatically. Open `http://localhost:8787` in a browser to find the chat UI and send messages into the session.